After finishing some edits, a developer still has to stage them and write a commit message that fits the repository's established style. Both chores can be delegated with a request such as "Stage my changes and write a commit message that follows our existing style." The tool that handles this is Claude Code, which runs `git` for the user once approval is given and matches the existing commit conventions.